**Switching off Google's retention and sharing for one Claude model**

Two values turn off Google's data retention and data sharing for a Claude model ahead of enabling Enterprise Frontier Safeguards (EFS, beta) on Google Cloud: `advancedAiEnabled` set to `false`, and `dataSharingEnabledProvider` set to `MODEL_PROVIDER_UNSPECIFIED`. The `updateMask` names both fields. One request covers one model, so repeat it for every project, model, and endpoint that has either setting on, using that endpoint's host and location. The method is `setPublisherModelConfig`, authorized with a gcloud access token and shown for location `us`:

```bash
curl "https://aiplatform.us.rep.googleapis.com/v1beta1/projects/PROJECT_ID/locations/us/publishers/anthropic/models/MODEL:setPublisherModelConfig" \
  -H "Authorization: Bearer $(gcloud auth print-access-token)" \
  -H "content-type: application/json" \
  -d '{
    "publisherModelConfig": {
      "claudeFeatureConfig": {"advancedAiEnabled": false},
      "dataSharingEnabledProvider": "MODEL_PROVIDER_UNSPECIFIED"
    },
    "updateMask": "claudeFeatureConfig.advancedAiEnabled,dataSharingEnabledProvider"
  }'
```